A newsroom produces a morning briefing with a recurring job on Claude Managed Agents. The agent stalls on each slow feed, and the developer assumes that letting it work in parallel with those fetches means deleting the job and building it again.

No rebuild is needed. The job is a scheduled deployment, in which each run has its own session, and the feature is async tools, which let the agent keep working while tool calls run. Scheduled deployments accept the `async_tools` field on both create and update, so the developer can update the existing deployment with `{"type": "enabled"}`.

Each run's session copies the value from the deployment, so a change applies from the next run. A briefing already in progress keeps its setting, because on a session the field is create-only. The agent's model must support async tools, and the client answering the calls must be ready for them.